A few dozen timed tasks are too small a sample to say much about the slowest 1 in 100 requests of a Claude application. A figure for that group drawn from so few runs should be read as a hint and not as a dependable result; reliability comes only with many tasks. The percentile affected is p99, and the `/claude-api latency-optimize` workflow notes this requirement on its "Slowest, p99" option.